**A one-time instruction that can stay in the history**

An app may want Claude to follow an instruction such as "answer this one as a table" for a single reply. Ideally the instruction applies now, costs no tokens later, and leaves the prompt cache and subsequent thinking blocks valid. A mid-conversation `role: "system"` message with `clear_at: "next_user_message"` behaves that way: it renders for the current turn, then sits in the history free of token cost, so repeated reminders never build up. The feature is named turn-scoped system messages. It launched in beta on September 1, 2026 under the header `mid-conversation-system-clear-at-2026-08-21`.